**Q: What kinds of limits can I override per workspace? I need the exact strings.**

The Claude API's Set Workspace Rate Limits endpoint (`POST /v1/organizations/workspaces/{workspace_id}/rate_limits/{rate_limit_id}`) accepts nine limiter types in the `type` field of each item in `limits`:

- `fast_itpmca`
- `fast_otpm`
- `input_tokens_per_minute`
- `input_tokens_per_minute_cache_aware`
- `output_tokens_per_minute`
- `requests_per_minute`
- `tokens_per_day`
- `tokens_per_minute`
- `tool_uses_per_second`

Take care with the two input-token types. `input_tokens_per_minute` counts every input token, including cache reads, while `input_tokens_per_minute_cache_aware` leaves cache reads out of the count. Pair each `type` with a `value`: an integer sets the workspace override, and `null` clears it so that the organization limit is the fallback.